Acquisitions, financials and significant approvals get a full narrative while routine items record only the action: that mix is the hybrid format for minutes. It is one of three possible house formats, the others being long-form narrative and action minutes. Claude is told to match exactly whichever one the user's seed documents (the basis of the minutes template) show. The instruction comes from board-minutes, a corporate-legal plugin skill in Anthropic's claude-for-legal repository, which calls the amount of discussion to capture the hardest part of minutes.